**Knowing when an enrollment export is finished**

A loop that exports Claude Academy enrollments from `GET /v1/organizations/academy/enrollments` in the Admin API needs a way to continue and a signal to stop. Both come from one value in each response. While that value is set, send another request with the same filters and the same order, and put the value in the `page` parameter. Once it is `null`, you have read the final page. The response field to watch is `next_page`.